**Q: A coworker said Claude Cowork's artifacts changed recently. What actually happened, and can I use the new kind yet?**

Anthropic posted an entry on its claude.com changelog titled "Claude Cowork now makes standard artifacts." The change is that an artifact you create in Claude Cowork now works like any other artifact in Claude. The entry calls these standard artifacts, as distinct from the earlier live artifacts. Anthropic says they are generally available. One exception applies: organizations that have customer-managed encryption keys, zero data retention, or a HIPAA-ready configuration keep using live artifacts. For everyone else, the artifacts Cowork makes are the standard kind found across Claude.